# Questions and Answers: List-Like Fields in Claude Code Slash Commands

Two fields in a Claude Code slash command's YAML frontmatter often hold several items: `allowed-tools`, which governs the tools the command may use, and `argument-hint`, which documents its arguments. The answers follow the plugin-dev plugin's frontmatter reference.

**Does `allowed-tools` have to be a YAML array?**
No. It takes either a string or an array of strings. `allowed-tools: Read` names a single tool, and `allowed-tools: Read, Write, Edit` is a comma-separated list. The array form puts one item on each line:

```yaml
allowed-tools:
  - Read
  - Write
  - Bash(git:*)
```

**Why set `allowed-tools` at all?**
The reference lists three motives. One is security: `Read, Grep` makes a read-only command limited to safe operations. Another is clarity, since a value like `Bash(git:*), Read` documents which tools are required. The third is enabling bash command output.

**How should arguments be written in `argument-hint`?**
Each one goes in its own square brackets, with a descriptive name and not a placeholder like `arg1` or `arg2`. The hint should be concise but clear.

**Does the order of the hint matter?**
Yes. The reference advises matching it to the positional arguments in the prompt. The hint `[app-name] [environment] [version]` goes with the prompt "Deploy $1 to $2 using version $3", so the application name comes first and the version last.

**Where is an argument marked as optional or required?**
The reference says to indicate optional versus required arguments in the description.